**Deferred tool definitions by default, with fallbacks**

Without any configuration, the Claude Agent SDK defers tool definitions and lets the agent discover them on demand. Three cases get upfront loading instead: models before Opus 4 and Sonnet 4, Microsoft Foundry deployments hosted on Azure, and Google Cloud Agent Platform models older than Claude Opus 4.5, Sonnet 4.5 and Haiku 4.5. A model on the SDK's unsupported-model list always loads upfront, whatever you configure. The feature is tool search, and its control is the `ENABLE_TOOL_SEARCH` environment variable, where `true` gives the same behavior and the same fallbacks as leaving it unset.